When Claude pulls a file from a connector (MCP server), completely or only in part, the Compliance API activity feed logs it. The record's `size_bytes` describes the entire file rather than just the piece fetched, and `mcp_server_id` says which connector supplied it. A null `claude_chat_id` has three possible causes: no chat was involved, the chat is incognito, or it could not be confirmed. These records have the type `claude_file_imported`.